Marisol runs a small pottery studio and has a finished HTML page listing her spring classes. The page sits on her computer, and she wants to send it to her students as something they can open from a message. Her question is whether a plugin for Claude can turn an HTML page into a link that she can pass along.

ShipStatic is a plugin in the Claude marketplace that fits this need. Its listing describes the job in one sentence: "Upload your HTML and get a link to share." For Marisol, that means two steps: she uploads her class schedule as HTML, and she gets back a link to give to her students. The plugin is made by a company with the same name, ShipStatic, and the marketplace marks it "Anthropic verified". Marisol can find it at https://claude.com/marketplace/plugins/shipstatic.